To find all the Claude calls from one diner's session, the developer of a restaurant's ordering assistant keeps a spreadsheet of timestamps and matches them against traces by eye. With several tables chatting at once, the matches are guesswork.

OpenTelemetry tracing in the Anthropic Java SDK accepts a conversation ID for a single Messages API call. The ID travels in the request options, given as a second argument to `client.messages().create`:

```java
var message = client.messages().create(params, RequestOptions.builder()
    .openTelemetry(OpenTelemetryRequestOptions.builder().conversationId("conv_42").build())
    .build());
```

`params` holds the message request as usual, and `"conv_42"` stands in for the assistant's own session identifier. Because the option covers one call, the developer passes it on each request in that diner's chat. The type used here is `OpenTelemetryRequestOptions`, not the client-level `OpenTelemetryOptions`.